**Briefing: What the Paddle MCP Server Offers a Billing Team**

*Subject.* This briefing covers the billing, subscription and reporting capabilities claimed for the Paddle MCP server in Paddle's plugin listing on the Claude marketplace. An MCP (Model Context Protocol) server gives an AI agent a set of tools to call.

*How the connection works.* The server is hosted and remote. An agent connects to it over HTTPS, and the tasks below become available once it is connected.

*Payment problems.* The listing states that a connected agent can investigate failed payments and resolve billing issues. The claim includes both finding out what happened and resolving the issue.

*Subscription changes.* Four kinds of change are named as things the agent can process:

1. Upgrades
2. Downgrades
3. Pauses
4. Cancellations

*Reporting and analysis.* The listing also says that the agent can generate reports and that it can analyze three subjects: revenue, refunds and transaction patterns.

*How these fit together.* The capabilities mix reading with acting. Analyzing refunds or looking into a failed payment means examining account data, whereas pausing or canceling a subscription changes something in the account. A billing team could therefore ask one connected agent to examine transaction patterns, look into a specific payment failure and process a customer's downgrade, since all three requests fall within what the listing describes for the same Paddle server.